**The proof tail in `/math-proof:siege`**

The proof tail is the closing stage of the siege skill in the math-proof plugin for Claude Code, from Anthropic's claude-plugins-official repository. Siege works on one hard mathematics problem in rounds of judge and worker sub-agents, and the tail begins once that round loop has ended. The loop can end in three ways: a CONCLUDE verdict from the skill's ledger script, a TAIL verdict, or the completion of round MAX_ROUNDS. The tail has five lettered steps: (e) draft, (f) refine, (g) select, (h) commit wave and (i) finalize.